**I downloaded just the notebook file for the Claude latency cookbook and opened it from my desktop. Is that enough, and where does my key go?**

The notebook file alone is not enough. "Latency Optimization on the Claude API" must be started from its `latency_optimization/` folder in the cookbooks repo, because it reads three directories by relative path: `assets/` (the mock data), `results/` (the logged runs), and `desk_agent/` (tasks, simulated tools, and graders). It also imports from `latency_stats.py`, which supplies statistics, tables, and charts.

Your Anthropic API key goes in a `.env` file in that same directory:

```
ANTHROPIC_API_KEY=your-anthropic-api-key
```

The notebook's Python setup cell calls `load_dotenv()` to load it.